By default, Claude Code exports OpenTelemetry metrics every 60000 ms, which is 60 seconds, and logs every 5000 ms. While debugging a telemetry setup, you can shorten the wait, for example to 10000 ms for metrics. Restore the intervals afterward for production use. The metrics value is set in milliseconds with `OTEL_METRIC_EXPORT_INTERVAL`, and its counterpart for logs is `OTEL_LOGS_EXPORT_INTERVAL`.

```bash
export OTEL_METRIC_EXPORT_INTERVAL=10000
claude
```